A Claude Approvals policy file in a repository changes how Claude Code Review follows that repository's **Review runs** setting, the option that normally decides when pull requests get reviewed. Where such a file exists, reviews can start that **Review runs** would not have started. Automatic reviews can also stop in that repository.